**Q: I need response headers from both a streamed reply and a tool runner loop in TypeScript. Same trick for each?**

No, each needs its own approach. In the Anthropic TypeScript SDK, `.asResponse()` belongs to `APIPromise`, the promise type that most methods such as `client.messages.create()` return. Helpers like `client.messages.stream()` and `client.beta.messages.toolRunner()` don't return an `APIPromise`, so `.asResponse()` isn't available on them.

For the streamed reply, call `.withResponse()` on the stream that `client.messages.stream()` returns, and read the response headers from there. For the tool runner, which sits under the SDK's `beta` namespace as `client.beta.messages.toolRunner()`, use SDK middleware to read the headers.